# Worked example: from a `/v1/models` response to Claude Code picker rows

With gateway model discovery enabled (`CLAUDE_CODE_ENABLE_GATEWAY_MODEL_DISCOVERY=1`, Anthropic Messages format), Claude Code builds rows for its `/model` picker from the `data` array that the gateway returns. It reads three fields per entry: `id`, plus `display_name` and `description`, which are optional. Suppose the built-in `sonnet` alias currently resolves to `claude-sonnet-5-5`, no managed setting restricts the models, and the gateway replies:

```json
{
  "data": [
    { "id": "claude-sonnet-5-5" },
    { "id": "claude-sonnet-5" },
    { "id": "my-gateway-claude-sonnet-4-6" },
    { "id": "bedrock/anthropic.claude-sonnet-4-5", "display_name": "Bedrock Sonnet" },
    { "id": "fast-default" }
  ]
}
```

1. `claude-sonnet-5-5` is the model behind the `sonnet` alias, so only the alias row appears.
2. `claude-sonnet-5` is a different model and receives a row of its own.
3. `my-gateway-claude-sonnet-4-6` has no `display_name`. Claude Code recognizes the ID and labels the row `Sonnet 4.6`. An unrecognized ID would be shown as is.
4. `bedrock/anthropic.claude-sonnet-4-5` passes the filter, which is a case-insensitive search for `claude` or `anthropic` at any position in the `id`. Its `display_name` differs from the `id`, so the row reads `Bedrock Sonnet`.
5. `fast-default` contains neither substring and is dropped.

Clients older than v2.1.223 kept only IDs beginning with `claude` or `anthropic`, which would have hidden entries 3 and 4.

Entry 1 shows one way a discovered ID merges into an existing row. The same happens when the ID is identical to an existing row's ID, or when the two IDs are spellings of one Fable version.